A writing assistant built on the Claude API might be partway through streaming a draft when a safety classifier refuses and a second model picks up the request. The assistant can keep rendering text live, place a marker at the handover, and determine which model produced the answer. These three tasks make up streaming a response with server-side fallback, a beta feature that applies only to requests carrying the `fallbacks` field. One exception to plan for is the tool runner, whose stream can fail once a fallback has occurred.